Without uploading lists, one skill in the Claude marketplace plugin PPC & Paid Media Skills plans which audiences paid ads should reach or skip. Its scope, as the plugin's listing puts it, is compliant prospecting, retargeting, exclusions, and audience tests. Automations.app makes the plugin, and the skill's name is `ppc-audience-segmentation`.